When a client asks a Model Context Protocol (MCP) server for a URI such as `file:///nonexistent.txt` and no such resource exists, the server is required to reply with a JSON-RPC error. The mandatory code for that error is `-32602` (Invalid Params). This MUST-level rule comes from SEP-2164, the Final MCP proposal created on 2026-01-28. Because a Final proposal is a historical record, later protocol changes are found in the current MCP specification and its changelog.